**Deploying to GKE: do I bake a key into the container image?**

*Our service worked locally after a gcloud login. It's moving to GKE now, and I assumed I'd have to ship a secret for Claude Models on Google Cloud (Anthropic managed).*

No secret has to go in the image. On Google Cloud, for example on GKE, Compute Engine, or Cloud Run, the SDK client automatically uses the service account attached to the workload. It gets there through Application Default Credentials (ADC), Google's standard credential lookup, as long as you pass no token provider or credentials object at client creation.

Workload Identity Federation and service account impersonation are supported too. Configure either one the way you would for any other Google Cloud API. The calling identity still needs the IAM permission that each request requires.